A senior reviewer notices that a randomly drawn sample skipped every large or odd transaction, and asks whether the team may choose some items deliberately. The audit-support skill in Anthropic's finance plugin describes a method for this, targeted (judgmental) selection, in which the tester picks items that match specific risk characteristics. It serves as a supplement to random selection for risk-based testing. It becomes the primary method when the population is small or highly varied. According to the skill, its advantages are a focus on the highest-risk items and efficient use of testing effort. Its disadvantages are that it is not statistically representative and may over-represent certain risks. For a large population, the reviewer's team can keep the random sample as the default and add targeted items to it, documenting the rationale for each.